A farm-equipment rental marketplace runs its booking assistant on Vertex AI. Its developer finds two similar product names in Anthropic's docs and cannot tell which one describes her setup.

Google Cloud has two separately named Claude offerings. "Claude Models on Google Cloud (Google managed)" is the docs' name for Claude on Vertex AI, so it is the one she uses. "Claude Models on Google Cloud (Anthropic managed)" is the other offering.

The words in parentheses decide which availability information applies. Statuses listed for Vertex AI describe the Google managed offering: PDF input is GA, compaction is in beta, and web fetch is not supported. Availability for the Anthropic managed offering is covered separately. If the marketplace later considers the Anthropic managed offering, she should look up each feature again there instead of carrying the Vertex AI statuses over.